**Xweather API & Maps: an overview of the plugin**

Xweather API & Maps is a plugin listed in the Claude marketplace, at https://claude.com/marketplace/plugins/xweather-api-maps. Its scope spans four Xweather products: the Xweather Weather API, Raster Maps, MapsGL and Webhooks. The marketplace description names those products first and then names four kinds of work, in an order that matches them.

The first kind of work concerns the Weather API. A request URL is the web address that a program calls to ask an API for data, and the plugin is described as both building these URLs and running them.

Map output comes second. Here the plugin generates two things, static map images and tile URLs. A static map image is a single fixed picture of a map, while a tile URL is the address of one of the small image pieces from which a larger map is assembled.

The third area is MapsGL development. An SDK, or software development kit, is a set of libraries that developers build into their own applications. Xweather API & Maps works with three MapsGL SDKs: the one for JavaScript, the one for Apple platforms and the one for Android.

Setting up push data delivery is the fourth task, and it corresponds to Webhooks. With push delivery, data is sent to a receiver instead of being fetched by a request each time.